Why can't a single `terraform apply` create a Claude API workspace and then manage Managed Agents resources inside it? The Anthropic Terraform provider authenticates first and plans second, and its credential determines which workspace it works in. The work is therefore split across two configurations. Apply the one that defines the `anthropic_workspace` and an `anthropic_federation_rule` for it, then run the other using a credential for that workspace.